**The 401 message says "revoked". Did my customer cut us off?**

*I use Claude Platform linked billing (beta) and just saw a 401 `authentication_error` from the Claude API with "revoked" in `error.message`. I assume that means the customer disconnected our app?*

Not necessarily. Refreshing a customer's OAuth tokens also revokes the access token that came before, so a request that still carries the earlier token can report "revoked" after an ordinary refresh. The word alone doesn't prove that the connection ended. (The connection is the record tying the customer's Claude organization to one of your user profiles.) Resend with the newest access token, or refresh. Linking again is called for only if the profile shows as **Unlinked**, you have no refresh token, or the refresh returns `invalid_grant`.